The Files API plus code execution beat pasting a table on both cost and accuracy in an Anthropic test with Claude Sonnet 5. The task was 25 aggregate questions over a public CSV of 1,862 rows, with reference answers computed by pandas. With the file uploaded and queried through code, Claude Sonnet 5 scored 25 of 25 for $0.40. With the table pasted in, it scored 7 of 25 for $5.01. Claude Opus 5 followed the same pattern. Prompt caching was not used in either approach.